# Directing an agent team in Claude Code

An agent team is a group of Claude Code sessions working together. One session, the lead, coordinates the others, which are called teammates and each have their own context window. The feature is experimental and stays off until `CLAUDE_CODE_EXPERIMENTAL_AGENT_TEAMS=1` is set in settings.json or the environment.

Control of the team happens in natural language. You tell the lead what you want, and it takes care of coordination, assigns tasks and delegates work according to what you said. Team size can be left to Claude, which chooses a number of teammates from the task, or it can be stated in the prompt along with a model:

```text
Spawn 4 teammates to refactor these modules in parallel. Use Sonnet for
each teammate.
```

How you see the teammates depends on the display mode. In-process mode keeps all of them inside your main terminal and works in any terminal. Split-pane mode gives every teammate a pane of its own, so all output is visible at once and you switch to a pane to interact with that teammate. Split panes need tmux or iTerm2, and Windows users run Claude Code and tmux inside WSL.

In-process is where every team starts, and it remains so until the `teammateMode` setting is changed. To reach a teammate in that mode, move through the agent panel with the up and down arrow keys, press Enter to view the selected teammate, and type to send it a message directly.

For panes wherever they're available, put this in `~/.claude/settings.json`:

```json
{
  "teammateMode": "auto"
}
```

Under `"auto"`, running Claude Code inside tmux or iTerm2 opens teammates in split panes, while other terminals keep them in-process.